**Predict the outcome: three successive updates to an idle Claude Managed Agents session (Python SDK)**

Each step below calls `sessions.update()` on the same session while it is `idle`, as the call requires. Decide what the session has afterwards before reading on.

**Update 1.**

```python
toolset = {
    "type": "agent_toolset_20260401",
    "default_config": {"permission_policy": {"type": "auto"}},
    "configs": [
        {"name": "web_fetch", "enabled": False},
        {"name": "web_search", "enabled": False},
    ],
}
client.beta.sessions.update(
    session.id,
    agent={
        "tools": [toolset, {"type": "mcp_toolset", "mcp_server_name": "linear"}],
        "mcp_servers": [{"type": "url", "name": "linear", "url": "https://mcp.linear.app/sse"}],
    },
)
```

*Outcome:* The session has the agent toolset and the Linear MCP server. `default_config` sets the toolset's permission policy to `auto`, and `configs` disables the two web tools by name. Both arrays have replaced whatever was there before.

**Update 2.** To add one more tool, a developer sends `tools` with the new tool, the Linear entry and a bare `{"type": "agent_toolset_20260401"}`.

*Outcome:* The bare entry lacks `default_config` and `configs`, so the policy falls back to `always_allow` and the web tools are enabled again. A custom tool sent without its `permission_policy` has the same fallback. The safe sequence is to `GET` the session, add the tool to the returned list, and `POST` the full list back.

**Update 3.** The developer restores the policy and chooses to keep web search and web fetch available for certain sites, sending a full `agent.tools` array with `allowed_domains` / `blocked_domains` among the per-tool web settings.

*Outcome:* The domain lists take effect for the rest of this session. The stored agent object does not receive them.